Journalists at Sofia's newsroom finish the company login in their browser, but Claude Desktop refuses the last step. The final page of their login comes from a different company hostname than the one where it began.

Claude Desktop on third-party (3P) accepts the authorization URL's host as the referrer of the sign-in callback, the request that returns the user to the app. To accept other hosts as well, the `inferenceIdpOidc` object (since version 2.7032.0) has `additionalRedirectReferrerHosts`, a string of space-separated hostnames.

Sofia does not have to guess the name. When the app rejects the callback because of its referrer, the app log names the rejected host. She copies that hostname into the attribute:

```json
{
  "inferenceIdpOidc": {
    "clientId": "<client-id>",
    "issuer": "https://<issuer>",
    "additionalRedirectReferrerHosts": "<rejected-host>"
  }
}
```